**Branching on what went wrong rather than on three digits**

*Every time I read our Claude API retry module, I have to stop and remember what 529 means. Do the SDK exceptions carry something more descriptive that I can branch on?*

They do. In the Claude API SDKs, every `APIStatusError` subclass exposes a `.type` property holding the error type string that the API returned. A 529 response carries `"overloaded_error"`, so a condition on that name explains itself to the next reader. In Python:

```python
try:
    msg = client.messages.create(...)
except anthropic.APIStatusError as e:
    if e.type == "overloaded_error":
        ...
```

The property lets you classify errors by type name instead of by status code. The spelling varies by language: Java uses `.errorType()` and Go uses `.Type()`, while Python, TypeScript, Ruby and PHP use `.type`.